Three clinicians at a trial site score the same participant examination, and the study's training lead worries that their ratings drift apart from each other and over time. The NIH/FDA clinical trial protocol template in the clinical-trial-protocol skill, part of Anthropic's healthcare repository, addresses this in Section 10.1.8. A site's quality management standard operating procedures (SOPs) should describe staff training methods and how that training will be tracked. If applicable, they should also describe calibration exercises conducted prior to and during the study to train examiners and maintain acceptable intra- and inter-examiner agreement, meaning consistency within one examiner's ratings and between different examiners. Since her study relies on examiner scoring, she would write into the SOPs both the calibration exercises before the start and those during the study.